Survey results that need analysis, trackers and planning sheets that must stay current, numbers that have to be pulled into a report, and plain-language questions about data are four kinds of spreadsheet work. They are the uses claimed by the Claude marketplace listing for Google Sheets, the plugin that connects Google Sheets spreadsheets to Claude.